# Three Sample Zoom Apps Compared: Poll, Whiteboard and Timer

The Zoom plugin in Anthropic's knowledge-work-plugins repository has an In-Meeting Apps guide whose samples include a poll, a collaborative whiteboard and a meeting timer/agenda. All three broadcast data, but they differ in what they hold and in when they send it.

| | Poll | Whiteboard | Timer/agenda |
|---|---|---|---|
| Data kept | Question, options and votes | Strokes drawn on an HTML canvas | Agenda items |
| Shape of one entry | An option index keyed by `participantId` | `from` and `to` coordinates, `color`, `width` | Title, duration in minutes, elapsed time, status |
| When it broadcasts | After a poll is created or a vote is recorded | On each mouse movement while drawing | When the agenda is set and on every one-second tick |

In the poll, the `participantId` that serves as the key is read from `zoomSdk.getMeetingContext()`. Results are then computed as a count for each option and that option's percentage of total votes.

The whiteboard draws each new stroke locally and broadcasts it to the others. Strokes that arrive from remote participants are painted by `drawStroke`, the same function that paints local ones.

For the timer, each agenda item moves through the statuses `pending`, `active` and `completed`. The app is configured with the capabilities `getMeetingContext` and `shareApp`, and it raises an alert once an item's elapsed time reaches its duration.